**So for clinical-note-extract I need connectors for my code lookups, but it will still run if one is missing. Correct?**

Correct on both counts. The prerequisites of the clinical-note-extract skill, in Anthropic's anthropics/healthcare repository, are connectors for whatever `check.via` values your extraction schema names. A field's `check` says how it is validated, and for a terminology check `via` determines which connector looks up the value. A missing connector does not block extraction. The affected fields stay unvalidated, with `code_status: "unvalidated"` for a terminology check, and the report names them.